A newspaper's infrastructure lead considers a withdrawn statement about a security control more urgent than a routine renewal. Her developer's first idea is to stamp a higher severity number on those records while converting them.

That number stays fixed. In the OCSF 1.6.0 mapping for Compliance API Security posture activities (OCSF is the Open Cybersecurity Schema Framework, an open schema for security events), `severity_id` is `1` (Informational) on every event, with no activity field feeding it:

```json
{ "type_uid": 300404, "severity_id": 1 }
```

Urgency is expressed one step later. Set an alert's priority in the detection rule that raises the alert. Here, the newspaper gives a high priority to a rule matching `type_uid` `300404`, the code for an attestation whose `action` is `cleared`, while the stored event still says Informational.